A Zoom task in which Whiteboard is central should be sent to `zoom-mcp/whiteboard`. A hybrid task, one that involves MCP tool calls as well as the REST API, should be sent to `zoom-mcp` and `rest-api` together, while a task that needs MCP alone goes only to `zoom-mcp`. Claude receives these routing instructions from `design-mcp-workflow`, a skill inside the partner-built Zoom plugin in the anthropics/knowledge-work-plugins repository.